**Which identifiers locate a session resource**

Pointing at one resource in a Claude API Managed Agents session takes two string values, one for the session and one for the resource. Each goes in the URL path of the request. The segment after `/v1/sessions/` is the parameter `session_id`, and the segment after `/resources/` is the parameter `resource_id`. Together they form the full set of path parameters for the beta Get Session Resource endpoint.